**A TypeScript implementation of MCP events on both sides**

For TypeScript developers looking for MCP events with server and client support across poll, push and webhook delivery, one implementation was named when the extension was proposed. It lives under `ext/events` subpaths of the official MCP TypeScript SDK, which are experimental. SEP-3415, the Model Context Protocol Events extension proposal created 2026-10-05, identified this work as typescript-sdk pull request #3209 and described it as under review at that time.